**Getting a credential for a configuration script**

A build engineer at an architecture firm asks Tomás for a credential so that a script can fetch the Claude Desktop deployment's settings. Tomás is the Primary Owner, which is the role that creates this credential: an Admin API key.

He follows these steps:

1. Sign in at claude.ai and switch to the organization of the Claude Desktop deployment.
2. Open **Organization settings > API** and click **Create key**.
3. Give the key a name and select its scopes: `read:desktop_config` to read the configuration, `write:desktop_config` to replace it. If these scopes don't appear, check that the right organization is selected.
4. Copy the key.

The last step can't be postponed, because the key can't be viewed again afterwards. The engineer's script then sends it in the `x-api-key` header when calling the Admin API's `desktop_config` endpoint, which serves the Enterprise Admin Console configuration as JSON.